**When the eval loop costs more than the user wants to pay**

If the estimate for iterating on a Claude API app's eval is too high, the simple reductions are to cut rounds, cut repetitions, or grade with a less expensive judge model. A fourth option shrinks the case set. Use the baseline run to see how much each case's result varies across reps, retain the K cases with the most variance, and confirm at the end with a full-set run of both baseline and winning version. That option is called trimming to the discriminating cases.